**When does Claude add product schema during a catalog refresh? Before or after the copy rewrite?**

After. The catalog refresh reference of the seo-ai-visibility skill, part of Anthropic's small-business plugin in the knowledge-work-plugins repository, ties structured data to one condition: "Once descriptions are clean, add `Product` schema with `Offer`." The catalog refresh is the skill's bulk product pass for stores, in which Claude scores every product, rewrites the worst ones and applies the changes in batches that the owner approves. Structured data, meaning machine-readable markup about each product, follows that cleanup. A store whose descriptions are still thin or duplicated gets its descriptions fixed first, and the `Product` and `Offer` markup is added once that work is done.